**Which server location information applies to a Claude account**

Someone on Claude Free, Pro or Max is using a consumer product, and that remains true when the account uses Claude Code. For these plans, Anthropic points to a separate Privacy Center article for consumer products. A customer of Claude Enterprise or the Anthropic API, by contrast, is using a commercial product, and Anthropic's commercial statements on server location and traffic routing are the ones that apply.